**Example of a prompt that keeps Claude's final answer to one line?**

Anthropic used this instruction in an issue-triage measurement on Claude Sonnet 5:

```text
4. Finish with exactly one line in this form: DECISION | LABEL | REASON where DECISION is one of: triage-now, needs-info, close-duplicate; LABEL is one of: bug-confirmed, needs-more-info, duplicate-candidate, feature-request, upstream-issue, perf, ui-polish; REASON is one clause under 15 words. Output nothing after that line.
```

It names an exact shape, restricts DECISION and LABEL to fixed lists, limits REASON to one clause under 15 words, and forbids trailing text. On the 20-issue job with prompt caching on, it used 39% fewer output tokens than a two-line format. Substitute your own fields and allowed values.